**Fetching, editing or deleting one organization webhook endpoint**

*Q: I have a webhook endpoint ID. How do I look at it, change it, or get rid of it with the Anthropic TypeScript SDK?*

A: Pass that ID to one of three beta methods on `client.beta.organization.webhooks`:

```ts
await client.beta.organization.webhooks.retrieve(webhookEndpointID, { ...params });
await client.beta.organization.webhooks.update(webhookEndpointID, { ...params });
await client.beta.organization.webhooks.delete(webhookEndpointID, { ...params });
```

Each one addresses /v1/organizations/webhooks/{webhook_endpoint_id}. Looking it up with `retrieve` is a GET, and changing it with `update` is a POST; either way you receive a `BetaOrganizationWebhookEndpoint`. Removing it with `delete` is a DELETE request, whose result is typed `BetaDeletedOrganizationWebhookEndpoint`.